**An enterprise policy message with no enterprise**

Aiko is a freelance web developer with no IT department. She clones a client's repository, opens `/mcp` in Claude Code, selects **Reconnect** on a database server, and reads `MCP server <name> is blocked by enterprise managed policy`.

Despite its wording, the message can come from settings she controls. A `deniedMcpServers` entry that matches the MCP (Model Context Protocol) server blocks it even when the entry is in her own `~/.claude/settings.json` or in the project's `.claude/settings.json`.

Aiko opens both files and looks for the settings that can produce the message: `deniedMcpServers`, `allowedMcpServers`, `strictPluginOnlyCustomization` with `mcp` locked, and `disableClaudeAiConnectors`. She finds a matching deny entry in the project's file and removes it. Someone whose user and project settings don't explain the block should ask their administrator which managed setting blocks the server.